"AI Fluency for educators", the Claude Academy course for faculty, instructional designers, and education leaders, is released under the CC BY-NC-SA 4.0 license. Its copyright notice is dated 2025 and names three holders: Rick Dakan, Joseph Feller, and Anthropic. Dakan and Feller are the professors whose AI Fluency Framework the course is based on.